Commuters get live answers from a ferry-timetable assistant, and overnight the same backend rewrites hundreds of route notices in bulk. The developer wants one ready-made AWS policy for both jobs. On Claude Platform on AWS, `AnthropicInferenceAccess` is the narrowest managed policy that can run inference, and it covers synchronous and batch calls alike.

It holds everything in `AnthropicReadOnlyAccess`, namely `Get*`, `List*` and `CallWithBearerToken`, and adds five actions: `CreateInference`, `CreateBatchInference`, `CancelBatchInference`, `DeleteBatchInference` and `CountTokens`. Narrowest does not mean narrow on reads. The `Get*` and `List*` wildcards come along, so the backend's principal can read all content in every workspace, including files and batch results belonging to other projects. If that reach is unwanted, swap the managed policy for a custom one listing only the actions the backend needs.